When a plugin works on the host in a Claude Desktop SSH remote session but its hooks never run, the deployment may be the reason. Check whether the device's Claude Code managed settings already block those hooks on the device, as `allowManagedHooksOnly` can, or as `strictKnownMarketplaces` does when its list excludes the plugin's marketplace. Check next whether inference comes from the Claude API, or whether a Claude apps gateway serves Code sessions `code` settings (`cli` settings don't count). Hooks are also left behind on devices configured through the Enterprise Admin Console. Other causes exist as well.